**Q: I've built a local MCP server for Claude Desktop and want it listed publicly. I assume everything goes through the developer portal, right?**

Not in your case. A local MCP (Model Context Protocol) server for Claude Desktop is listed in the directory as a desktop extension, and those go through the desktop extension submission form. The developer portal is the route for two other kinds of submission: plugins and remote connectors. The choice therefore depends on what you built. Use the desktop extension submission form for a local server, and use the developer portal if you are submitting a plugin or a remote connector.